Why might a program on a Windows PC miss a Claude API sign-in that succeeded a minute ago? Check where each step ran. A sign-in made with the command-line tool inside WSL (Windows Subsystem for Linux) is found by code that also runs in WSL, so launch the program there. WSL is also where that tool, the `ant` CLI, can be installed on Windows, using `curl -fsSL https://platform.claude.com/install/ant.sh | sh`.